`enableHD` and `enableFullHD` are the HD video options of `ZoomMtg.init()` in the Zoom Meeting SDK for Web Client View, and HD video requires SharedArrayBuffer. `enableHD` enables 720p and defaults to true for version 2.8.0 and later. `enableFullHD` enables 1080p for webinars and defaults to false. A related cross-origin option, `disableCORP`, is meant for development without COOP/COEP headers.

```javascript
ZoomMtg.init({
  leaveUrl: 'https://yoursite.com/meeting-ended',
  enableHD: true,
  enableFullHD: true,
});
```